**Reference card: the two calls that replace your agent loop, by language**

A hand-written agent loop becomes two calls in Claude Managed Agents (beta): one creates a session, which stores the conversation history server-side, and the other streams that session's events. The names differ across SDKs, and the streaming call differs most.

| Language | Create a session | Stream its events |
| --- | --- | --- |
| Python | `client.beta.sessions.create()` | `client.beta.sessions.events.stream()` |
| Ruby | `client.beta.sessions.create()` | `client.beta.sessions.events.stream_events()` |
| Go | `client.Beta.Sessions.New()` | `client.Beta.Sessions.Events.StreamEvents()` |
| C# | `client.Beta.Sessions.Create()` | `client.Beta.Sessions.Events.StreamStreaming()` |
| Java | `client.beta().sessions().create()` | `client.beta().sessions().events().streamStreaming()` |
| Rust | `client.beta().sessions().create()` | `client.beta().sessions().events().stream()` |
| PHP | `$client->beta->sessions->create()` | `$client->beta->sessions->events->streamStream()` |
| CLI | `ant beta:sessions create` | `ant beta:sessions:events stream` |
| curl | `POST /v1/sessions` | `GET /v1/sessions/{session_id}/events/stream` |

**Before these calls.** Two objects come first in a migration. An environment supplies the networking and runtimes that the agent needs. An agent definition receives the system prompt and tool selection from your old code.

**Around these calls.** If the agent reads files from your disk, upload them with the Files API and mount them on the session as `resources` (`Resources` in C# and Go). If you wrote handlers for custom tools, they stay in your process: your event loop runs them when an `agent.custom_tool_use` event arrives and replies with `user.custom_tool_result`.

**After these calls work.** Run a test session, and only then route production traffic to the migrated flow.

Teams on Amazon Bedrock should read the Bedrock-specific Managed Agents guidance first, because parts of the general migration don't apply there as written.